**Q: I was already paying for Max 20x when the Claude 4 Invite Contest ran. Would winning have made my plan free for four months?**

Not on Max 20x. Winners who already subscribed to the Max plan received a $100 off coupon applied for four months, beginning in the month after their current month. What that covered depended on the usage level:

- **Max 5x:** the four months of the Max plan were completely free.
- **Max 20x:** the $100 off coupon applied, but the winner was still responsible for $100 per month to remain at the 20x usage level.

As a Max 20x subscriber, you would have paid $100 per month for those four months while keeping 20x usage.